**Seeing that a hook is running and cancelling the wait**

Pressing Esc cancels a Claude Code prompt that is held up by a SessionStart hook, starting with version 2.1.271. A user can also tell when a hook is active, because the spinner reports it along with elapsed time. That spinner message appears for SessionEnd, PreToolUse, UserPromptSubmit and SessionStart hooks. Anthropic's changelog groups these changes as improved hook feedback.